A plugin skill in Claude Cowork, such as `/synthesize-research` from the Product Management plugin, is a starting point. It can be customized with your own practices and expertise, or the work completed in a task can be saved as a skill of your own. A prompt covering both options is:

```
Make what we've done in this task so far into a skill, or edit the /synthesize-research skill with my feedback.
```

A few minutes of conversation is enough for the skill to run with your standards afterward.